**Browser permissions for the Zoom Cobrowse agent portal**

Auto-playing media, camera access, microphone access, screen capture and location services are the five permissions that the Zoom-hosted Cobrowse agent portal's iframe must be given, according to the get-started guide in the Zoom plugin for Claude (partner-built, anthropics/knowledge-work-plugins). A developer embedding the portal declares them together, separated by semicolons, in the iframe's `allow` attribute.

```html
allow="autoplay *; camera *; microphone *; display-capture *; geolocation *;"
```